API version `2026-10-21` determines how Anthropic's SDKs and the `ant` CLI transmit an API key. Releases that send this version place the key in the `authorization: Bearer` header. The API itself, including the Admin API endpoints under `/v1/organizations/*`, accepts a key in either of two forms:

```
x-api-key: sk-ant-admin...
authorization: Bearer sk-ant-admin...
```